Industry Definition & Market Size is the first part of the Industry Overview in the report template of the initiating-coverage skill, from the equity-research plugin in Anthropic's anthropics/financial-services repository. It asks for 2-3 paragraphs on four topics: the industry's definition and scope, its current market size, its historical growth rates, and its key trends and drivers. It also calls for a market size chart, a visual of market growth running from historical figures through projected ones.